A used-car price checker runs several lookups at once, and its developer wants a per-job summary: tokens used, web lookups made and time spent working. Two time figures come back, and they disagree.

Both are on the Claude Managed Agents session object, and they measure different things. `usage.active_seconds` is the time during which at least one thread was running, with concurrent overlap counted once. `stats.active_seconds` sums each thread's time. If two threads run side by side for the same 30 seconds, the first reports 30 and the second 60.

For time during which anything was working, the summary should use `usage.active_seconds`. For total effort across threads, it should use `stats.active_seconds`. The cumulative `usage` object also covers the rest: token counts, and `server_tool_use`, which counts web search and web fetch requests.